A paralegal has a batch of contract files, and one of them asks for a password every time her Python script tries to read it. She knows the password and wants the script to unlock the file and to report a problem rather than crash.

The advanced reference of the PDF skill in the research-agent demo (`research-agent/.claude/skills/pdf/REFERENCE.md` in the anthropics/claude-agent-sdk-demos repository) handles password-protected PDFs with the pypdf library:

```python
# Handle password-protected PDFs
from pypdf import PdfReader

try:
    reader = PdfReader("encrypted.pdf")
    if reader.is_encrypted:
        reader.decrypt("password")
except Exception as e:
    print(f"Failed to decrypt: {e}")
```

The code opens the file with `PdfReader`, checks `reader.is_encrypted`, and calls `reader.decrypt("password")` only when that check is true. Because both the opening and the decryption sit inside the `try` block, an exception from either step is caught and printed as "Failed to decrypt" followed by the error. She replaces the filename and the password string with her own.